"Meeting SDK (macOS) Pointers" is the Zoom plugin's short reference file for the Zoom Meeting SDK on macOS, and one of its guidance items concerns host actions. The wording is: "Confirm auth/signature and role alignment before host actions." Two checks therefore come ahead of anything done as host: the authentication and signature, and the alignment of the role. The Zoom plugin is a partner-built Claude plugin in Anthropic's `knowledge-work-plugins` GitHub repository, where this file is `skills/meeting-sdk/references/macos.md`.